**If I never executed an action, it seems dishonest to return a result for it. Shouldn't unrun browser calls just be dropped?**

They still need answers. In the browser use tool (`browser_toolset_20260801`), one turn can hold a batch of member calls, for example `left_click`, then `type`, then `key`. If the click fails, you skip the others but return a result for each that says so:

```json
{
  "type": "tool_result",
  "tool_use_id": "toolu_01FkP8rTz6uYh2mNq4LsXw7v",
  "toolset_name": "browser",
  "is_error": true,
  "content": "Not executed: an earlier action in this turn failed."
}
```

That result is accurate, since it states that nothing ran. Dropping the calls breaks the request: the Claude API returns `invalid_request_error` when any member `tool_use` from an earlier turn lacks a matching `tool_result`. Give each skipped result the `tool_use_id` of its own call.